Two teams at a travel company move to Claude Fable 5.2 in the same sprint. The itinerary planner comes from Claude Opus 5, and the fare-dispute agent comes from Claude Fable 5. The planner team has two things to audit, while the dispute team has one.

Every Claude Fable 5.2 request follows two Messages API rules. Adaptive thinking is always on, so `thinking: {"type": "disabled"}`, or `{"type": "enabled"}` with `budget_tokens`, returns a 400 error. Forced tool use isn't supported, so `tool_choice` of `{"type": "any"}` or `{"type": "tool", "name": "..."}` returns a 400 `invalid_request_error`.

From Claude Opus 5 or an earlier Claude Opus model, both rules are breaking changes, and the planner team checks `thinking` as well as `tool_choice`. On Claude Fable 5 and Claude Mythos 5, adaptive thinking is already always on, so of these two rules only forced tool use is new for the dispute team.